**The collector's binary check versus OpenShell enforcement**

The binary check in the openshell-policy collector (anthropics/claude-quickstarts) counts a connection as use of a rule only if the connecting binary is listed in that rule. NVIDIA OpenShell's enforcement is looser, since it also lets the children of a listed binary use the rule. When a child process such as a `git` helper opens a connection, the line is logged under the child's path and the collector drops it. A rule with no `protocol: rest` that is used only through children therefore shows no use. The error runs toward less access.